**Where Claude Desktop on 3P looks for AWS config and credentials**

With no bearer token set, Claude Desktop on 3P, the third-party inference deployment of the app, defaults to `~/.aws` as the folder for AWS config and credentials files. An administrator who keeps these files somewhere else can name that folder in the **AWS config directory** setting, unless the provider is Amazon Bedrock Mantle, which ignores the value. The setting is a string that dates from version 1.2581.0, and its key is `inferenceBedrockAwsDir`.